Why limit an agent to trusted hosts if it never holds the secret? In Claude Managed Agents (beta), responses from outside services reach the sandbox with nothing redacted, so a debugging endpoint that repeats request headers would return the credential to sandbox code. A service sending it back is the only stated way for such code, even agent-written code under prompt injection, to read the value. Otherwise the secret stays out of reach, because vaults, as an intentional security boundary, never place credentials in the sandbox.